A chief information security officer is drafting next year's plan. His team already relies on a vendor for finding, ranking, checking and fixing weaknesses, and he wants to know whether that vendor intends to stay in that lane or cover more ground.

If the vendor is Kai, its co-founder and CEO, Galina Antova, has stated the direction. The process he has in mind is Continuous Threat Exposure Management (CTEM), which means identifying, prioritizing, validating and remediating exposures. Antova said: "Kai's roadmap expands autonomous defense beyond the CTEM cycle, into domains where the intelligence Kai has already built creates a direct path to deeper, more specialized coverage." Her reasoning is that the intelligence Kai has already built, on a platform that uses Claude as its analysis layer, leads into those new domains. This is a statement about Kai's roadmap, made in Anthropic's customer case study.